**Questions and answers on hours and quantities in quote-build**

These answers describe the quote-build skill in Anthropic's Claude for Manufacturing plugin.

*Where do machine hours come from?*
They come from a ladder set out in `reference/hours-ladder.md`, applied per operation with the best source first. Rung 1 is a cited routing for this part and revision. Rung 2 is closed-job actuals without the `probable_standard` flag. Rung 3 is geometry-derived hours from the confirmed estimate, always by the feature path and also by the CAM path where Fusion and plant cutting data exist. Rung 4 is first principles, with a note of what would firm it up.

*Can a routing for a different revision be used?*
It is displayed as superseded, and no price is built from it.

*What about flagged actuals and library feeds?*
Actuals marked `probable_standard` cannot outrank rung 3. Library feeds (`fusion_default`) count as rung 4 and carry the label "library defaults, not plant data."

*Are setup and run combined?*
No. They are carried separately at every rung.

*What happens when two rungs disagree?*
The skill has Claude compute the variance in code and flag it, naming its drivers, once it passes the threshold in the Plant context configuration, or 15%, which is printed verbatim as "default threshold, not plant-set". Every hour, range and variance is sent to the figures block.

*Will Claude supply quantity breaks the intake form lost?*
The skill forbids it. If `quantities` has one entry while the ambiguous register shows that breaks were requested, Claude quotes that entry and states that the breaks were not captured. Likewise, an `ambiguous_register` entry on a field the quote depends on is handled by quoting one value, naming it and stating the other.